`external_key_not_found` and `external_key_provider_mismatch` are HTTP 400 error codes from the Claude API's beta Update Google-Managed Project Data Controls endpoint. The first means that the organization has no active External Key (an `ekey_...` ID) matching the one given. The second means that the External Key is held by a key management service that this endpoint does not take. Each message names the field involved, and the mismatch message also names the service that the endpoint does take.